**Q: Cortellis Regulatory MCP: what data does it hook Claude up to?**

It connects Claude to Insira's global regulatory content. The Cortellis Regulatory MCP is the connector that appears in the Claude marketplace on claude.com under the name Cortellis Regulatory Intelligence, credited to Insira. Its listing characterizes the content with two adjectives, "trusted" and "human-curated", and those are the listing's own descriptions of the material. The scope is given as global, and the listing names life sciences and regulatory teams as the people the connector is designed for. Once connected, users work with that regulatory content directly within Claude.